A developer who is evaluating the Anthropic API gets a one-line message from his company's contracts team: "Does this vendor have anything for HIPAA, and is a BAA on offer?" He has only looked at the technical side so far and is unsure how to reply.

The answer has two parts. For its commercial products, such as the Anthropic API and Claude for Work, Anthropic offers a HIPAA-ready configuration, and a BAA is available. He should repeat those terms exactly, because the credential is described as a "HIPAA-ready configuration (BAA available)".

He should also tell the team that the statement concerns commercial products. Claude Free, Pro and Max accounts are consumer products and are addressed separately, even when those accounts use Claude Code. For further details and copies of compliance documents, the contracts team can visit Anthropic's Trust Portal.